**Q: Is there anything from Anthropic on how to actually roll out Claude Cowork to a department?**

Yes. Anthropic published a guide called "Deploying Claude across your organization," which walks through how to deploy Claude Cowork across a business function. Claude Cowork is the product that connects Claude to a person's desktop and files so it can complete tasks end to end. The guide covers three things: where to start, how to structure a pilot, and best practices for scaling what works. Its examples are drawn from Anthropic's own finance, legal, sales and product teams, along with customers running Claude Cowork in production.